A volunteer who helps maintain Anthropic's Claude Cookbooks opens the issue tracker on a Monday, finds a long report she doesn't know how to answer, and wishes for help reading it and wording a reply that matches how the project talks to its community.

The anthropics/claude-cookbooks repository on GitHub has a file for this job: `.claude/commands/review-issue.md`. It defines a command whose description reads "Review and respond to a GitHub issue". The command takes one argument, `$ARGUMENTS`, which is the number of the issue to review. Its task statement asks Claude to review that issue and help draft an appropriate response based on the repository's community guidelines. She supplies the issue number, and Claude's role is to study the issue and propose the reply for her.